So that no module gets resolved from the repository's own `node_modules`, the Anthropic TypeScript SDK's ecosystem tests never run a project in place: it is copied to a temporary location beside a copy of `.pack/`, where the SDK tarball sits. When a project fails, its temp copy is always retained. Retaining the copies of passing projects as well takes the `--keep` flag of `pnpm test:ecosystem`, and parallel execution of projects comes from the same command's `--jobs N` flag.